**Seasonal adjustment and the 400-day threshold**

Anthropic's Small Business plugin, published in the GitHub repository anthropics/knowledge-work-plugins, includes a skill named inventory-planner. One of that skill's reference files, `reference/seasonality.md`, deals with three matters: when an inventory order should be adjusted for the season, when the business owner should be asked instead, and how to state which of the two was done.

The dividing line is the length of the sales history. Claude is instructed to compute a seasonal adjustment only when at least 400 days of history are available. That span holds a full year plus enough overlap to compare the same weeks year over year. Below it, Claude is told not to compute a multiplier and to ask the owner.

The reference gives its reasoning directly. A seasonal factor drawn from nine months of data is "arithmetic performed on an assumption." It has the look of a real number, such as "1.6x for June", and real stock will be bought on it. The owner already knows the season better than that figure does, and the question takes one line.

When history falls short of a year, Claude is to say how much it has and ask a single question: roughly what multiple applies in the coming season? Without an answer, the plan uses the current rate and adjusts as that rate moves. With an answer, Claude uses it and labels the buy list with the number's origin, as in this sample wording: "Sized at 1.8x current velocity per your estimate, not from history." Six weeks later an unlabeled adjusted number cannot be told apart from a computed one, and the label lets the owner recalibrate next quarter.